**`ToolResultContent` (MCP)**

`ToolResultContent` holds the result of a tool use, provided by the user back to the assistant in Model Context Protocol (MCP) sampling. It requires `type` (always `"tool_result"`), `toolUseId` and `content`. The fields `structuredContent`, `isError` and `_meta` are optional.

```json
{
  "type": "tool_result",
  "toolUseId": "call_abc123",
  "content": [
    {
      "type": "text",
      "text": "Weather in Paris: 18°C, partly cloudy"
    }
  ]
}
```

The interface is deprecated as of protocol version 2026-07-28 (SEP-2577) and remains in the specification for at least twelve months.